# Spot the mistakes: a compaction request that looks almost right

Compaction, in beta on the Claude API for Fable / Mythos 5/5.1/5.2, Opus 4.6+ and Sonnet 4.6+, summarizes older context on the server in long conversations. This TypeScript draft tries to use it and goes wrong in four places.

```typescript
// Draft with errors
const messages: Anthropic.MessageParam[] = [{ role: "user", content: "Hi" }];
const response = await client.messages.create({
  model: "claude-opus-5-6",
  max_tokens: 16000,
  messages,
  context_management: { edits: [{ type: "compact-2026-01-12" }] },
});
const reply = response.content[0].text;
messages.push({ role: "assistant", content: reply });
```

**1. The method and types are the non-beta ones.** Compaction goes through `client.beta.messages.create` with `betas: ["compact-2026-01-12"]`, and the history is typed `Anthropic.Beta.BetaMessageParam[]`.

**2. The beta flag was pasted in as the edit type.** The hyphenated string belongs in `betas`. The edit under `context_management` is `compact_20260112`, with an underscore.

**3. The reply is read by position.** The content can also hold a `compaction` block, so look for the block whose `type` is `"text"`, using `Anthropic.Beta.BetaTextBlock` in the type guard.

**4. Only the text is stored.** The API expects the `compaction` block back on later requests. Pushing a string drops it; pushing `response.content` keeps it.

```typescript
// Corrected
import Anthropic from "@anthropic-ai/sdk";

const client = new Anthropic();
const messages: Anthropic.Beta.BetaMessageParam[] = [
  { role: "user", content: "Hi" },
];
const response = await client.beta.messages.create({
  betas: ["compact-2026-01-12"],
  model: "claude-opus-5-6",
  max_tokens: 16000,
  messages,
  context_management: { edits: [{ type: "compact_20260112" }] },
});
messages.push({ role: "assistant", content: response.content });
const textBlock = response.content.find(
  (b): b is Anthropic.Beta.BetaTextBlock => b.type === "text",
);
const reply = textBlock?.text ?? "";
```